**Every job in my TypeScript service builds a fresh `options` object for the Claude Agent SDK. Should I send that same configuration with each Managed Agents run?**

No. In Claude Managed Agents (beta), you define the configuration a single time, and the server stores it as an agent and versions it. The per-run `options` object in TypeScript, or `ClaudeAgentOptions(...)` in Python, gives way to one `client.beta.agents.create(...)` call. From the command line the equivalent is `ant beta:agents create`, and over HTTP it is `POST /v1/agents`. Here is the Python form:

```python
from anthropic import Anthropic

client = Anthropic()

agent = client.beta.agents.create(
    name="Task Runner",
    model="claude-opus-5-6",
    tools=[{"type": "agent_toolset_20260401"}],
)
```

Later runs refer to that stored agent by `agent.id` and `agent.version` when they create a session.